A help desk lead at a furniture manufacturer hears that Claude now has one place to run sign-in settings for a whole company. She wants to know whether it has shipped and whether it is meant for teams like hers.

The feature is called centralized management. Anthropic announced on November 5, 2026 that it was available in beta. The announcement is aimed at IT teams and admins, and it lists two account types: Enterprise and API.

Centralized management runs single sign-on, directory sync (SCIM), domains and groups from the parent organization, which represents the company across its Claude Enterprise and Claude Platform organizations. The console is at admin.claude.com. At the beta launch, not every parent organization or organization was eligible, so her first step is to check the setup guide.